**A trace of calls and results from an MCP server**

Producing one line per MCP tool call and one line per result takes a short loop in Go. Call lines show the server, the tool and its input. Result lines show whether an error occurred and the content as raw JSON. In the Anthropic Go SDK's beta MCP connector for the Claude API, those two cases correspond to `anthropic.BetaMCPToolUseBlock` and `anthropic.BetaMCPToolResultBlock`, reached through `AsAny()`.

```go
for _, block := range response.Content {
    switch b := block.AsAny().(type) {
    case anthropic.BetaMCPToolResultBlock:
        fmt.Println("result:", b.IsError, b.JSON.Content.Raw())
    case anthropic.BetaMCPToolUseBlock:
        fmt.Println("call:", b.ServerName, b.Name, b.Input)
    }
}
```